Deshawn, a tech lead, committed a version floor and ceiling to his repository's `.claude/settings.json`, hoping to keep teammates on tested Claude Code releases. Nothing changed: old versions still start, and no message appears.

The file is the problem. Claude Code's `requiredMinimumVersion` (oldest version allowed to start) and `requiredMaximumVersion` (newest version allowed to start) work only in managed settings, which an organization deploys. Anywhere else, Claude Code ignores them without a warning. Deshawn needs an administrator to deploy them, for example in `managed-settings.json`:

```json
{
  "requiredMinimumVersion": "2.1.285",
  "requiredMaximumVersion": "2.1.345"
}
```

Each value is a three-part version string, and a value that isn't a valid version is ignored. Both keys are unset by default, so no floor or ceiling applies until someone sets one. They require Claude Code v2.1.163 or later.